**Getting edited values onto a Helm-managed Claude Enterprise MCP tunnel**

Suppose `values.yaml` has been edited and the running Claude Enterprise MCP tunnel on Kubernetes must pick up the edit. Two recorded values are needed: the version of the tunnel chart and its digest. They go after the chart path as `:<chart-version>@<chart-digest>`. For an install with the default name `mcp-tunnel`, the command that deploys the file with that chart is `helm upgrade`:

```bash
helm upgrade mcp-tunnel \
  oci://us-docker.pkg.dev/anthropic-public-registry/charts/tunnel:<chart-version>@<chart-digest> \
  -n mcp-tunnel \
  -f values.yaml
```